`/check-access` is one of the slash commands in the Zscaler plugin for Claude, a plugin for managing the Zscaler cloud security platform. It checks whether a specific URL is accessible to a given user or group. The check is made via the policies of ZIA, the Zscaler product for internet access.